**How should I lay out the text of a multistep operation inside an Agent Skill? Mine includes a validation check that absolutely has to happen.**

Write the operation in `SKILL.md` (the Skill's main instructions file) as clear steps in sequence, and make the check a step of its own. Explicit steps prevent Claude from skipping critical validation. Anthropic's example workflows share one shape: a checklist of all steps comes first, and then every step gets a bold heading with its instructions beneath it. Here is how two steps read in the PDF form filling example:

```markdown
**Step 2: Create field mapping**

Edit `fields.json` to add values for each field.

**Step 3: Validate mapping**

Run: `python scripts/validate_fields.py fields.json`

Fix any validation errors before continuing.
```

Because validation has its own number, heading and command, it is a visible part of the sequence.